**Q: I've seen TextToQuant tool names such as `get_backtest` and `compare_backtests`. What else is on the plugin's tool list?**

Beyond the tools for handling backtests, the Claude marketplace listing for TextToQuant includes several more. Names that mention conditions or context are `analyze_conditions`, `filter_by_context` and `get_context_trades`. Three refer to indicators: `get_indicator`, `get_indicator_preview` and `delete_indicator`. Scan alerts and notifications appear in `create_scan_alert`, `delete_scan_alert` and `get_notification_channels`. The list also has `get_candles`, `cancel_portfolio_sweep` and `describe_capabilities`. The plugin's stated features include performance by indicator context, custom indicators, crypto market scans and alerts.